A paralegal who recently installed Anthropic's commercial-legal plugin from the claude-for-legal repository has heard that it has special handling for cloud software subscriptions. He has a vendor's subscription agreement to check and wonders what he should type to start that handling.

He does not start it himself. The saas-msa-review skill, which reviews SaaS subscription agreements, carries this setting in its front matter:

```yaml
name: saas-msa-review
user-invocable: false
```

The skill is a reference that another command loads. Its description says it is loaded by `/commercial-legal:review` when a SaaS or subscription agreement is detected. The paralegal therefore runs `/commercial-legal:review` on the contract, and once the agreement is detected as a SaaS or subscription deal, the skill's guidance on renewals, price escalation, data portability, uptime SLAs and subprocessor rights comes into play.